**Operator's log: one MCP tunnel on a single host**

These are my notes from running an MCP tunnel, the Claude Platform feature (research preview) that links Claude to MCP servers in our private network. I hold the admin role.

*Entry 1.* The tunnel exists in the Claude Console and nothing flows. That is expected: traffic needs the tunnel stack running in our network and dialed in with the tunnel token.

*Entry 2.* We have one host and no Kubernetes cluster, so Docker Compose it is. Helm would be the choice for a cluster. Both support programmatic access and the manual flow, and I went manual.

*Entry 3.* On the detail page, under **Connection**, I clicked the eye icon (**Show token**) and then the copy icon, and stored the value in the stack's secret store. That reveal is now in our Compliance API activity log. A click on **Rotate token**, which invalidates the token and issues another, would be logged as well. I registered our CA certificate and started the stack.

*Entry 4.* A colleague created a Claude Managed Agents session with our tunneled server and asked the agent to use one of its tools. We saw a tool call and then its result, which is how a working connection looks.

*Entry 5.* Time to replace the CA certificate. I registered the new one next to the old, leaving both active, and redeployed the proxy with the new key pair. I did not revoke anything yet.

*Entry 6.* The tool request again returned a call and a result, so traffic is flowing. Only then did I click **Revoke** on the old certificate's row. It is still listed, now with a **Revoked** badge.